**"How much is Claude costing?"**

"How much is Claude costing?" is the spend section of the Analytics Overview page for Claude Team and Enterprise plans. It shows usage limits, spend concentration, total spend and spend by model. Total spend and spend by model can be viewed month-to-date, quarter-to-date, year-to-date or for 1 year, and the total spend graph plots actual spend and list price. On a seat-based Enterprise plan, spend reports appear only when the organization has enabled usage credits. They then cover overage spend only and leave out usage within seat-based allotments.